While building a request validator for her university lab's internal tools, a research engineer has to mark each header as mandatory or not. She reaches the call that takes a graduating student out of the lab's organization and wonders whether her validator should reject a request that carries no version header.

It should let the request through. On the Claude API's Remove User endpoint, `DELETE /v1/organizations/users/{user_id}`, which removes a member from the organization, `anthropic-version` is an optional header whose value is a string. When she does send it, a curl request can include it this way:

```bash
-H 'anthropic-version: 2026-10-21'
```

In her validator's entry for Remove User, she types `anthropic-version` as a string and leaves it marked as not required.